**Q: What does an MCP server send on the wire when it closes a listen subscription cleanly?**

A: It sends a `SubscriptionsListenResultResponse`. In Model Context Protocol (MCP) version 2026-07-28, that is the successful JSON-RPC response to the client's `subscriptions/listen` request, and the server sends it when it tears the subscription down gracefully. For a request whose ID was `listen-1`, the message is:

```json
{
  "jsonrpc": "2.0",
  "id": "listen-1",
  "result": {
    "resultType": "complete",
    "_meta": {
      "io.modelcontextprotocol/subscriptionId": "listen-1"
    }
  }
}
```

The envelope has the three fields of any JSON-RPC result response: `jsonrpc`, `id` and `result`. Here `result` is a `SubscriptionsListenResult`, and the subscription ID in its `_meta` equals the response's `id`. If the transport closes abruptly, no such message is sent.